# How to change seat types on a seat-based Claude Enterprise plan

These steps apply to legacy seat-based Claude Enterprise plans, which have Standard and Premium seats. Standard provides the core Enterprise features and usage limits, while Premium adds higher usage limits on top of everything in Standard. Admins and above can reassign seat types.

## Move one member

You can shift people between the two types within the seats your plan already has.

1. Open **Organization settings > Members**.
2. Find the member.
3. Click the dropdown under **Tier**.
4. Choose "Standard" or "Premium."

A move from Premium to Standard lowers the member's usage limits, and a move from Standard to Premium raises them.

Only seat types that your plan owns appear in the **Tier** dropdown. A plan with no seats of a given type has to purchase one before that option shows up. When the plan has Premium seats but every one is taken, choosing "Premium" for another user brings up a prompt to buy an additional seat.

## Swap two members without buying a seat

"No seat assigned" is a Tier option that removes a member's access to Claude while keeping them in the organization. Use it to free a Premium seat when all of them are occupied. Here User A is on Premium and User B is on Standard.

1. In **Organization settings > Members**, set User A to "No seat assigned." One Premium seat is now open.
2. Set User B to "Premium," which fills the open seat.
3. Set User A to "Standard."

Freeing User A's seat first is what avoids the purchase prompt.